`agent.custom_tool_use` is the Claude Managed Agents event that a host-side orchestrator, the process reading the session's stream, acts on. It checks the event's type, tool name and permission, runs the call with arguments from `event.input` and the host's key, and returns the output. Here `linear` is the host's own Linear client, and the code uses the TypeScript beta SDK.

```ts
for await (const event of stream) {
  if (event.type === 'agent.custom_tool_use' && event.name === 'linear_graphql' && event.evaluated_permission === 'allow') {
    const result = await linear.request(event.input.query, event.input.vars)
    await client.beta.sessions.events.send(session.id, {
      events: [{
        type: 'user.custom_tool_result',
        custom_tool_use_id: event.id,
        content: [{ type: 'text', text: JSON.stringify(result) }],
      }],
    })
  }
}
```